Creating an event in Zoom Events and calling the Event actions endpoint share one granular OAuth scope, `zoom_events:write:event`. The remaining operations each have their own: `zoom_events:read:list_events` for listing events, `zoom_events:read:event` for getting one, `zoom_events:update:event` for updating and `zoom_events:delete:event` for deleting. All five scopes also come in a form ending in `:admin`. These mappings make up the Events table in the scopes reference of the Zoom plugin for Claude.